**Reapplying a whole project after edits**

After changing several files that already manage Claude API resources, you don't have to name each one. The lockfile `claude-lock.json` knows which files are tracked, and all of them get reconciled when you run a bare `ant apply` (`ant` CLI 1.30.0 or later). New resource files below the lockfile's directory aren't tracked yet; in a terminal session, that same bare command shows them and asks whether to add them.